`chat-on-message`, `recording-change`, `media-sdk-change` and `device-change` are events fired by the Zoom Meeting SDK Web Component View. The first delivers chat messages and the second reports recording status. The last two are grouped as media device events. In the partner-built Zoom plugin's example (anthropics/knowledge-work-plugins), the `device-change` callback takes no payload, while the `media-sdk-change` callback receives one.

```javascript
client.on('media-sdk-change', (payload) => {
  console.log('Media SDK:', payload);
});

client.on('device-change', () => {
  console.log('Device changed');
});
```